# Deny, ask and allow: permission changes in Claude Code 2.1.319

Claude Code's permission rules come in three kinds. A deny rule refuses a tool call, an ask rule puts a prompt in front of it, and an allow rule lets it through. The release of November 6, 2026, version 2.1.319, settled several cases where these rules meet.

**A broad deny over an exact ask.** A session can hold an ask rule for one exact Bash or PowerShell command while a wider deny rule also covers that command. The release resolved the overlap in favor of the deny: the command was refused, and no prompt appeared.

**Monitor's WebSocket watch.** The watch was made subject to any rule written for every Bash command. A deny rule of that scope refused the watch. Under an ask rule of that scope, the prompt could no longer be skipped by an allow rule on Monitor, by bypass mode or by auto mode.

**The `which` command.** The Bash tool began requesting permission before it ran `which` with flags that fall outside a lookup/display set.

**Cloud sessions that move.** A cloud session can move to a new worker. When the session's deny and ask rules couldn't all be kept across that move, 2.1.319 dropped its session-scoped allow rules, meaning the allow rules that belong to that one session. A person working in such a session may therefore be asked again about something they had already allowed. The drop was tied to that condition: it applied when the deny and ask rules could not all be carried over.